The `update` method under `client.beta.vaults.credentials` in the Python SDK edits an existing credential in a Claude Managed Agents vault (beta). It can change secret values and `display_name`, plus `injection_location` (which parts of a request receive the secret) on environment variable credentials. To rotate an `mcp_oauth` credential, put the type, the new access token, its expiry and the new refresh token in `auth`:

```python
client.beta.vaults.credentials.update(
    credential.id,
    vault_id=vault.id,
    auth={
        "type": "mcp_oauth",
        "access_token": "xoxp-new-...",
        "expires_at": "2099-12-31T23:59:59Z",
        "refresh": {"refresh_token": "xoxe-1-new-..."},
    },
)
```